On a team that builds scheduling software for clinics, a quality engineer spends his mornings sorting test results by hand. Some tests fail outright, some pass one day and fail the next, and others simply take too long. He already works with an AI agent and wonders whether it could run the Playwright tests and point out the troublesome ones.

The Endform plugin covers that job. It is listed in the Claude marketplace at claude.com/marketplace/plugins/endform. Endform is a service that runs an existing Playwright suite in parallel. According to the listing, the plugin lets an agent run a team's tests on Endform and find three kinds of problem tests: failing, flaky, and slow. Those categories match his morning sort, with "flaky" being the term for tests whose results are inconsistent. With the plugin, his agent can both run the tests and find the ones that need attention.